Two codebases power a concert-ticketing business: a Ruby back office and a PHP storefront. Corporate IT gave the team one Amazon Bedrock token and no AWS keys or IAM roles, and both apps need Claude.

A Bedrock bearer token replaces AWS credentials, and both Anthropic SDKs take it as an API key alongside a region. In Ruby:

```ruby
require "anthropic"

client = Anthropic::BedrockClient.new(
  api_key: "your-bearer-token",
  aws_region: "us-west-2"
)
```

In PHP:

```php
<?php

use Anthropic\Bedrock;

$client = Bedrock\Client::withApiKey('your-bearer-token', 'us-west-2');
```

Ruby uses named arguments, while PHP takes the token first and the region second. Either client can then call a model such as `us.anthropic.claude-opus-4-6-v1` on the `bedrock-runtime` endpoint. Models numbered 4.6 or lower, that one included, don't support API version `2026-10-21` on Bedrock, which the latest SDK sends by default. Pin each SDK to the last major version before it to avoid possible 400 errors.